# Worked example: importing an existing MCP tunnel into Terraform

A team already has an MCP tunnel, which lets Anthropic reach MCP servers inside its private network, and now wants the Anthropic Terraform provider to manage it as an `anthropic_beta_tunnel` resource.

**Credentials come first.** The team's API key is of no use for this job, since the API refuses API keys for tunnels, and it refuses `ant auth login` logins too. An engineer uses a workload identity federation token with the `workspace:manage_tunnels` scope; one with `org:admin` would also qualify. A tunnel belongs to the workspace of such a token.

**Next is the identifier.** Import works by tunnel ID, the unique identifier that carries the prefix `tnl_`. With a resource named `example_beta_tunnel` in the configuration, the command is:

```shell
terraform import anthropic_beta_tunnel.example_beta_tunnel '<tunnel_id>'
```

The engineer puts the real `tnl_` identifier in place of `<tunnel_id>`.

**Then the team reviews the read-only attributes.** There are four:

- `id` holds the `tnl_` identifier.
- `domain` is the hostname that Anthropic assigned to the tunnel.
- `created_at` gives the creation time as an RFC 3339 datetime string.
- `archived_at` uses the same format for the time of archiving and is null when the tunnel is not archived.

**One value stays outside Terraform.** The tunnel's own token does not appear among the resource's attributes, so Terraform has no stored copy of it. When the team needs that token, it retrieves it from the Console or the API.